Getting validated JSON from a Claude Agent SDK agent takes two steps. First, write a JSON Schema that describes the data wanted. Second, hand that schema to `query()`, the function that runs the agent, as one of its options. The value passed is an object with the type `"json_schema"` and the schema itself, written in Python as:

```python
{"type": "json_schema", "schema": schema}
```

The option that receives this value is spelled differently per language: Python calls it `output_format`, and TypeScript calls it `outputFormat`.